A customer success director is tired of assigning Claude each small job by hand. He would like it to suggest useful work toward reducing response times, while the final calls stay with him.

For proactive or scheduled work, Claude Tag should be told what it owns and where the person decides. One way to set this up is a north star, which is a single ambitious, measurable goal. A person posts that goal in a channel Claude reads and pins it there. The director might pin a target such as cutting median first-response time in half this quarter, and say that Claude owns the analysis while staffing changes are his decision. Claude in that channel can then propose work toward the goal on its own.